21 CFR 312.32(c)(1) defines what a sponsor reports as a suspected adverse reaction. As quoted in the FDA clinical protocol template of Anthropic's clinical-trial-protocol skill: "The sponsor must report any suspected adverse reaction that is both serious and unexpected." The regulation adds a limit, which is that an adverse event is reported as a suspected adverse reaction only if there is evidence to suggest a causal relationship between the drug and the event.